**Long waits before each turn**

Suppose every turn in a Claude Sonnet 5.5 conversation follows a wait of at least 6 minutes. Holding the 5-minute prompt cache open with refresh calls (keep-alive requests) then carries a penalty that grows with the wait. In Anthropic's triage measurement, where each keep-alive session's tokens were re-billed at the longer duration's prices, the penalty reached 66% to 73% for 45-minute pauses, 9% to 10% for 20-minute pauses, and 7% for 6-minute pauses. For this pattern on the Claude API, the 1-hour cache setting was cheaper.